**Q: Which matter types and confidentiality levels can I pick during the ai-governance-legal matter intake?**

The intake is the interview that `/ai-governance-legal:matter-workspace new <slug>` runs when creating a matter in this plugin from Anthropic's claude-for-legal repository. For matter type, the skill tells Claude to read the plugin's practice profile for typical categories, and it lists six for ai-governance-legal: use case (internal), vendor AI review, AIA (an AI impact assessment), regulatory change, policy project and other. For confidentiality there are three levels: standard, heightened and clean-team. Choosing heightened prompts extra care in cross-matter settings.